**What is IDC Quanta? I came across it in the Claude marketplace and the name doesn't tell me much.**

IDC Quanta is a connector listed in the Claude marketplace on claude.com, and it connects Claude to IDC's research library. Its purpose is to bring IDC research and data into the answers, outputs and artefacts that come out of a conversation with Claude, with every figure cited to its source. The listing describes that material as 60+ years of trusted and proprietary IDC research and data. The connector retrieves only IDC content that the user is entitled to, and its marketplace page has an "Add to Claude" link.